**Q: How does Anthropic's Terraform provider decide which Claude API workspace it works in? I see a `workspace_id` argument but can't tell if I need it.**

**A:** The credential decides. On the Claude API, `workspace_id` is optional in the Anthropic Terraform provider (`anthropics/anthropic`, in beta), and setting it normally doesn't select anything. If you set it and it differs from the credential's workspace, the provider stops.

One exception applies from provider version 0.2.0. An API key that isn't scoped to a workspace acts in the workspace that `workspace_id` names. That exception doesn't cover Admin API keys. In every other case on the Claude API, reaching a different workspace means using a different credential, not editing `workspace_id`.